**Interview question: "How would you tell whether a smaller Claude model makes our agent faster?"**

*A weak answer* sends a few prompts to each model, records time to first token (TTFT, the wait before the first token arrives) and tokens per second, and picks the winner. A smaller Claude model usually does win on both numbers, so this test mostly confirms what was expected and says little about finished work.

*A strong answer* covers three points.

The candidate first names the ways a smaller model can lose its lead. It may write several times as many tokens. It may take more calls to reach the end. It may think before producing any output, in which case the first thing the user sees comes later despite the shorter TTFT.

Next comes the metric. Models are ranked by seconds per completed task, measured on the team's eval, with output tokens per task shown alongside. The reasoning is that a faster model isn't automatically a faster task, and the token figure helps explain a surprising time.

The third point is the one most often missed: trying another model is a migration. Swapping the model name in an otherwise unchanged request may not represent what would ship. The candidate model's breaking changes are applied before any timing, either in a test runner or behind a flag, so that it runs as it would in production.

*Follow-up:* "So do we fully migrate to each model we test?" No. Each candidate needs only its breaking changes in the test setup. The full migration is reserved for the model the team then adopts.